While switching a photo-archive agent away from asking before every step, a developer also deleted the approval handler as dead code. Most runs now go through untouched, but now and then one freezes partway.

The handler was not dead. The agent's toolset in Claude Managed Agents now uses this setting:

```typescript
default_config: { enabled: true, permission_policy: { type: "auto" } },
```

Under `auto`, a call that gets no determination arrives with `evaluated_permission: "ask"` and pauses for the client's decision, the same as calls under `always_ask`. The TypeScript event loop still has to check `event.evaluated_permission === "ask"` on `agent.tool_use` and `agent.mcp_tool_use` events, then send a `user.tool_confirmation` event with `tool_use_id: event.id` and a `result` of `"allow"` or `"deny"` through `client.beta.sessions.events.send`.

The restored handler should ask a person or apply a rule. It answers `deny` when nobody is watching the run and never answers `allow` to every paused call.